**Q: We have a company deck that took us weeks to get looking right. Am I correct that Brightdeck in Claude can add slides to it without wrecking the design?**

Yes, that is what Brightdeck's Claude marketplace listing claims. The plugin can add slides to a deck you already have, and it can edit existing decks as well. According to the listing, new slides match the deck's existing fonts, colors and layouts, "so the rest of the presentation stays exactly as your team built it." One of the listed features states the same point directly: "Add new slides to an existing PowerPoint without breaking its design."